`$response->withBody(...)` and rewinding are the two ways for an Anthropic PHP SDK middleware to leave a response usable after reading its body. The SDK still has to decode that body, so the middleware must rewind it or return the response with a new body. A streaming body can't be rewound and has to pass through unread. This example is for non-streaming requests:

```php
use Psr\Http\Message\RequestInterface;
use Psr\Http\Message\ResponseInterface;

$logBody = function (RequestInterface $request, \Closure $next): ResponseInterface {
    $response = $next($request);
    echo $response->getBody()->getContents(), PHP_EOL;
    $response->getBody()->rewind();
    return $response;
};
```